Claude connectors link Claude to apps and services. According to Anthropic's announcement of July 14, 2025, they let Claude have access to the same tools, data, and context that the user has. Anthropic said this access transforms Claude "from a helpful assistant into an informed AI collaborator," one that gives more relevant responses and can work with the user directly in the user's tools.